Someone who asks Claude to publish a web page from a Slack channel that includes a guest won't get one if Claude Tag is running there with channel-only access. The fix is to move to a channel that has no guests and ask again. The pages in question, hosted on claude.ai, are called artifacts, and publishing them is unavailable while a guest is present when **How should Claude work in channels with guests** is set to **Channel only** on the **New** Claude Tag version.